**We run claude-haiku-5-5 for cheap jobs and claude-opus-4-8 for older pipelines. Is refusal handoff limited to the top-tier 5.x models?**

No, both of yours are supported. Resumable Messages (beta on Claude Platform, header `resumption-2026-10-08`), including having another model take over a refused turn, lists these models:

- Haiku: `claude-haiku-5-5`
- Sonnet: `claude-sonnet-5`, `claude-sonnet-5-5`, `claude-sonnet-5-6`
- Opus: `claude-opus-4-8`, `claude-opus-5`, `claude-opus-5-5`, `claude-opus-5-6`
- Mythos: `claude-mythos-5`, `claude-mythos-5-1`, `claude-mythos-5-2`
- Fable: `claude-fable-5`, `claude-fable-5-1`, `claude-fable-5-2`

Picking the model for the retry has its own condition: after an `available_on_other_model` refusal, `model` must be one that a fallback credit retry allows.